**Q: Where do the Claude Security plugin's suggested patches end up, and how do I apply one?**

The Claude Security plugin for Claude Code puts them in the `patches/` folder of the report, inside the timestamped report directory in your repository. The folder holds one `F<n>.patch` file per finding, a short note beside each patch explaining the change and how to apply it, and an index. You apply a patch with git:

```
git apply CLAUDE-SECURITY-<ts>/patches/F<n>.patch
```

Here `<ts>` stands for the report directory's timestamp and `<n>` for the finding's number.